**Am I right that Rogo can generate LBO and merger models, not only DCFs?**

Yes. Rogo's Claude Marketplace listing names seven kinds of financial modeling output: DCFs (discounted cash flow models), LBOs (leveraged buyout models), merger models, operating models, trading comps, transaction comps and forecasts. "Comps" is short for comparables, and the listing includes both the trading and the transaction variety. Rogo is a finance research platform powered by Claude, and developing these financial models is one of the four capabilities its listing describes.